`file.sensitivity_labels.type` takes one of four values in a file frame, the message that the beta file checks of Claude Enterprise Inference hooks send to an organization's AI security server for an upload. Each value needs its own branch in a Microsoft Purview (MIP) label rule. `found` calls for GUID matching, `not_applicable` for a decision from the frame's other fields, and `unreadable` and `not_checked` for explicit policy choices. This Python function picks the branch:

```python
KNOWN = {"found", "unreadable", "not_applicable", "not_checked"}

def label_answer(frame):
    answer = frame["file"]["sensitivity_labels"]["type"]
    return answer if answer in KNOWN else "not_checked"
```

An unfamiliar value is handled as `not_checked`.